When a Zoom App takes over video rendering through the Layers API, it can do so in two forms, and the Zoom Apps SDK gives each its own running context. Placing an overlay on the user's camera feed corresponds to `inCamera`. Replacing gallery view with a full-screen custom layout, which follows `runRenderingContext`, corresponds to `inImmersive`. Both descriptions come from the Zoom Apps SDK reference in the partner-built Zoom plugin for Claude, held in Anthropic's knowledge-work-plugins repository.